For the Fable and Mythos families, Anthropic SDK middleware supports seven models. Middleware is the SDK hook that executes developer code before the HTTP client sends a request and after it receives the response. Three supported models are Fable models: `claude-fable-5-2`, `claude-fable-5-1` and `claude-fable-5`. Four are Mythos models: `claude-mythos-5-2`, `claude-mythos-5-1`, `claude-mythos-5` and `claude-mythos-preview`.